Priya maintains a plugin marketplace and wants a later step in her nightly workflow to know what the refresh job did: what moved, what was left alone, and where to review it.

She runs `bump-plugin-shas`, a GitHub composite action in the `anthropics/claude-plugins-community` repository. It refreshes the pinned commit SHAs of external entries in `marketplace.json`, validates each plugin at its new SHA, and opens or updates a single pull request. The action has three outputs, and they match her three questions:

- `bumped` is a JSON array of `{name, old_sha, new_sha}`, listing the entries that moved.
- `skipped` is a JSON array of `{name, reason}`, listing the entries that were not bumped.
- `pr-url` is the URL of the bump pull request, empty if there was nothing to bump.

Her follow-up step reads those three names: `bumped`, `skipped` and `pr-url`.